`CLAUDE.md` in the anthropic-sdk-typescript repository, a guide for human and AI contributors, says never to tell failures apart by matching the text of an error. Its reason is that the text changes without notice. The same list of rules shared by every client library says to keep secrets out of errors, logs, and debug output, and states that "Library code never prints to stdout."